**Q: Claude Tag just returned a 503, "credential injection temporarily unavailable; retry the request". Did we misconfigure something?**

This HTTP 503 in Claude Tag's federated agent access says that something was briefly unavailable, and so does the similar reason "injection capacity exceeded; retry the request". Anthropic's identity service, your cloud provider's token exchange, or your authorization server may have answered with a server error (5xx) or a 429, or timed out. A failure from moments earlier may still be in backoff. It's also possible that your organization has reached its limit on new identity tokens, the tokens Claude presents to your systems to sign in. Asking Claude to retry after a minute is the first step.